**How do I get my organization's Claude API traces sent to our OpenTelemetry collector? What's the minimum I have to send?**

Register a telemetry destination with `POST /v1/organizations/telemetry_destinations`. A telemetry destination is an OpenTelemetry endpoint that belongs to your organization. The request body has two required parameters: `endpoint_url`, the base URL of your collector's OTLP/HTTP endpoint, and `workspaces`, which says which of the organization's workspaces the destination covers. A minimal body looks like this:

```json
{
  "endpoint_url": "https://gateway.example.com",
  "workspaces": { "type": "all" }
}
```

The other body parameters are optional: `display_name` for a readable name, `headers` for request headers sent with every delivery, and `traces` for the trace settings. The `anthropic-version` request header is optional on this endpoint too.